# Incident walkthrough: a 400 error from a Go fallback retry

A service built on the Claude Go SDK uses `betafallback.BetaRefusalFallbackMiddleware()`, the beta middleware that resends a request to a fallback model after `stop_reason: "refusal"`. A non-streaming call is refused, and the caller then receives a 400 error from the fallback model.

**First suspect: the credit token.** A refusal can carry a fallback credit token when the request includes the `fallback-credit-2026-07-01` beta. The Go SDK, like the PHP SDK, always sends that beta. (Python, TypeScript, C#, Java and Ruby send it by default through their `betas` option, where an empty list sends none and leaves refusals without a token.) A failing token doesn't explain the error, though. The middleware sends the token with `mode: "best_effort"`, so the retry survives a token that fails.

**Why the logs show two retries.** After a 400 error, Go and PHP send a retry that had a token once more without it. If that also fails, the error is raised. Python, TypeScript and Java raise a non-streaming retry's error without that extra attempt.

**The actual cause.** The original request set a `speed` that the fallback model doesn't support. The middleware passes settings along without adapting them to the fallback model, so an unsupported `speed` or effort level produces that model's 400 error. One setting is treated differently: `thinking: {"type": "between_tools"}` goes out as `disabled`, unless the entry's own `thinking` applies.

**The fix.** Such settings belong on the fallback entry. Adding `"speed": null` to the entry removes the field from the retry, and giving `speed` a supported value replaces the request's value.